# Audit checklist: Code sessions and the terminal under Claude Desktop on 3P restrictions

Use this list after setting `isLocalDevMcpEnabled` to `false` in Claude Desktop on third-party (3P), the key that stops users from adding local MCP servers in Settings. It assumes `isDesktopExtensionEnabled` is unset. Code sessions are the sessions in the app's **Code** part.

**Allowed throughout the app**

- [ ] The servers in `managedMcpServers` are all intended.
- [ ] Plugins in the organization plugins directory are reviewed. Their servers are allowed, local ones too, though `.mcpb` and `.dxt` files are not.
- [ ] Remote servers bundled by other installed plugins are accounted for, including plugins that users installed.

**Additionally allowed in Code sessions**

- [ ] Remote servers that users define in Claude Code's own configuration can load.
- [ ] On 20.24353.0 or later, plugins you require or install automatically from `allowedPluginMarketplaces` can start local servers. Setting `isDesktopExtensionEnabled` to `false` as well stops them.

**Not stopped by this key**

- [ ] Hooks of user-added and marketplace plugins still run programs on the device.
- [ ] Their language servers do the same in Code sessions.

**Dependent on Claude Code's managed settings**

- [ ] `isLocalDevMcpEnabled` stops local servers in user-added and marketplace plugins only when Claude Code's own managed settings don't take precedence over the app's restrictions.
- [ ] If you deploy those settings to the device, they restrict marketplaces too, since in Code sessions they can override the app's restrictions.
- [ ] Terminal use is covered separately. `userPluginMarketplacesEnabled`, the app's key for user-added marketplaces, doesn't apply to Claude Code in a terminal, so the restriction goes in Claude Code's managed settings.